A language-school franchise has a placement-test grader and a casual pronunciation-tip bot, both on Claude Opus 4.8. The developer remembers that US-only processing used to be a company-wide decision and is considering a second account just to treat the two products differently.

That memory describes Claude Platform's legacy opt-out, an organization-level setting that restricted all requests to US-based infrastructure. Data residency controls replace it with two finer mechanisms.

Per call, the `inference_geo` parameter selects `"us"` or `"global"` on Claude 4.6 and later models. Per workspace, the Console's `default_inference_geo` and `allowed_inference_geos` settings enforce a geo policy across all keys in that workspace.

One organization is enough. The grader can live in a workspace that allows only `"us"`, while the tip bot's workspace defaults to `"global"` and overrides single calls with any other allowed geo.